A legal technologist added several community-written tools for his department a while ago. One may be out of date, one he wants to switch off for now, and one nobody uses. The `legal-builder-hub` plugin in Anthropic's Claude for Legal manages installed community skills and has a command for each case.

For the first, `/legal-builder-hub:auto-updater` checks for updates to installed community skills. For the second, `/legal-builder-hub:disable` turns a skill off without removing its files. For the third, `/legal-builder-hub:uninstall` uninstalls a community skill, provided it was installed via the hub. Both the disable and uninstall commands are backed by the skill-manager skill. Separately, a scheduled agent called registry-sync periodically checks the watched registries, the lists of community skills the hub follows, for updates.